**Q: I read that session counting changed on November 20, 2026, so every chat has used the new logic since then, right? One long-running chat seems to disagree.**

Not every chat switched that day. The Claude Enterprise Analytics API rolled the change out gradually across Chat and Cowork unified, and existing chats could change later than new ones. Until the rollout reached a chat, it followed the previous rule.

That previous rule counted a chat as a session once it had moved into a Cowork cloud session, a sandbox where Claude runs code, and kept counting it on later days. Uploading some types of files could trigger the move. Your long-running chat may simply have remained on that older logic.